**Reviewing Claude Managed Agents work after an identity change on Google Cloud**

Claude Managed Agents sessions and deployments on Claude Models on Google Cloud (Anthropic managed), the Claude API run by Anthropic for Google Cloud projects, continue running after their creator's access is revoked. When you remove a user or rotate a service account, review the sessions and deployments that the identity created. A scheduled deployment (beta) is stopped by pausing, updating or archiving it. A running session is stopped with a `user.interrupt` event, followed by a wait for the `idle` status.